`test-servers/configs/cancellation-modern-http.json` is the test server config in the MCP Inspector repository for reproducing cancellation on a modern (2026-07-28) Streamable HTTP connection. After building the test servers, start it from the repo root:

```bash
node test-servers/build/server-composable.js --config test-servers/configs/cancellation-modern-http.json
```

Connect the Inspector, run the `slow_task` tool, wait a few seconds and click **Cancel**. The server's terminal then prints how far the task got before it stopped.